**Which names matter for the thinking prefix check?**

*Quick one: what do I look up, and is the result identical on every Claude model?*

Look up `prefix_mismatch_behavior` and `input_transformations`. The prefix check belongs to preserved thinking on the Claude API: the API recomputes the `system` prompt, `tools` and messages that preceded a `thinking` block and requires them to match the block's `signature`.

The result varies by model, so don't assume that a finding on Claude Fable 5.1 carries over to Claude Fable 5.2. Defaults also differ by model and surface, so choose `"error"` or `"drop_block"` explicitly, and log `input_transformations` or the 400 errors. The result by model is published on the `/prefix-checks` page under `https://platform.claude.com/docs/en/build-with-claude/preserved-thinking`.